**Anyone have working TypeScript for an Agent SDK prompt generator that sleeps until my chat user sends something?**

Keep unsent text in an array and store a `wake` callback that resolves the generator's wait:

```typescript
import type { SDKUserMessage } from "@anthropic-ai/claude-agent-sdk";

const pending: string[] = [];
let wake: (() => void) | null = null;
let closed = false;

function pushMessage(text: string): void {
  pending.push(text);
  wake?.();
}

function closeInput(): void {
  closed = true;
  wake?.();
}

async function* userMessages(): AsyncGenerator<SDKUserMessage> {
  while (true) {
    const text = pending.shift();
    if (text !== undefined) {
      yield { type: "user", message: { role: "user", content: text }, parent_tool_use_id: null };
    } else if (closed) {
      return;
    } else {
      await new Promise<void>((resolve) => (wake = resolve));
      wake = null;
    }
  }
}
```

Call `pushMessage()` for each user message and `closeInput()` when the chat closes, and pass `userMessages()` as the `prompt` of `query()`. The generator checks `pending` before `closed`, so it returns only once the array is empty.